**What URL do I hit to push events into a Claude Managed Agents session?**

Use the Send Events endpoint, `POST /v1/sessions/{session_id}/events`, which is in beta. On the Claude API the full address is:

```
https://api.anthropic.com/v1/sessions/$SESSION_ID/events
```

Replace `$SESSION_ID` with the ID of the session you want to reach. That ID belongs in the URL path; the JSON body carries only the `events` array, which lists what you are sending, such as a `user.message` or a `user.interrupt`. The method is POST. Claude Platform on AWS and Google Cloud (Anthropic managed) expose the same `/v1/sessions/$SESSION_ID/events` ending under their own base URLs, so the `api.anthropic.com` host above applies to the Claude API.